A finance analyst at a mid-sized distributor has heard colleagues talk about hooking Claude up to company databases. She wants to find a ready-made option in Anthropic's own catalog and would like to know where to look and what to click.

One such option is CData Connect AI, which has a listing in the Claude marketplace at claude.com/marketplace/plugins/cdata-connect-ai. Its tagline there reads "Managed MCP platform for 350 sources," where MCP names the kind of server through which the product links Claude to data systems. The page carries an "Add to Claude" option, which opens in a new tab. So the analyst's path is to visit that address, read the description and tool list for CData Connect AI, and choose "Add to Claude."